**`client.messages.create()` with a guarded parse (Claude Python SDK)**

`client.messages.create()` returns a response whose `stop_reason` can be checked before any parsing. This Python example requests JSON through `output_config` and loads the last `text` block only at `end_turn`:

```python
import json
import anthropic

client = anthropic.Anthropic()

response = client.messages.create(
    model="claude-opus-5-6",
    max_tokens=1024,
    messages=[{"role": "user", "content": "Extract the city: We ship from Lisbon."}],
    output_config={
        "format": {
            "type": "json_schema",
            "schema": {
                "type": "object",
                "properties": {"city": {"type": "string"}},
                "required": ["city"],
                "additionalProperties": False,
            },
        }
    },
)

if response.stop_reason == "end_turn":
    texts = [block.text for block in response.content if block.type == "text"]
    print(json.loads(texts[-1])["city"])
else:
    print(f"No usable output: {response.stop_reason}")
```

Every other stop reason lands in `else`, including `schema_enforcement_failed`, which models later than Claude 5.5 can return for a schema mismatch.